**Our forum doesn't need instant moderation. Is there a cheaper way to use Claude than checking posts one by one?**

Yes. When real-time moderation isn't necessary, you can reduce costs by moderating messages in batches. Put multiple user messages into the context of one prompt and ask Claude to assess which of them should be moderated. The Claude API then receives one request for the whole group of posts.

The condition matters here: this approach is meant for cases where a decision can wait, such as a forum whose new posts are collected and reviewed together. Larger batches can lower costs, but they might also bring a slight decrease in quality, so expect to test a few sizes on your own content.